**`additionalProperties: true` gives me a 400. Why?**

*I wanted to let Claude add extra fields when it finds something useful.*

Claude structured outputs don't allow open-ended objects. For objects, `additionalProperties` must be `false`, and any other value returns a 400 error. That holds for both JSON outputs and strict tool use. As a result, Claude can return only the keys that you list:

```json
{
  "type": "object",
  "properties": {
    "city": { "type": "string" }
  },
  "required": ["city"],
  "additionalProperties": false
}
```

When you can't know the keys in advance, ask for an array whose items each have a `key` and a `value`. Some schema rules differ on Claude 5.5 and earlier models.